Missing the beginning of an agent's reply is the risk when PHP code posts its prompt first and subscribes second. A Claude Managed Agents session stream is not a replay: events from before the connection opened do not come through it. So the subscription comes first, using a streaming Guzzle client as transporter, and the user message follows. Iteration and cleanup come last. This ordering in the beta sessions API is called stream-first, and its opening call is `streamStream()`.

```php
$events = $client->beta->sessions->events;
$transport = new GuzzleHttp\Client(['stream' => true]);

$stream = $events->streamStream($session->id, requestOptions: ['transporter' => $transport]); // 1
$events->send($session->id, events: [                                                         // 2
    ['type' => 'user.message', 'content' => [['type' => 'text', 'text' => 'Explain the build script']]],
]);
foreach ($stream as $event) { /* 3: handle, break on a final status */ }
$stream->close();                                                                              // 4
```